**Q: I thought Claude's cache markers only worked on the system prompt. Can I tag tool results or images too, and how many can I use?**

They aren't restricted to the system prompt. A `cache_control` breakpoint, which marks the end of a prefix to cache, can sit on any content block in a Claude API request. That includes system text blocks, tool definitions, and message content blocks whose type is `text`, `image`, `tool_use`, `tool_result` or `document`.

The limit is on the count: one request can carry no more than 4 breakpoints. So you can't tag every block in a long conversation. Spend the four where stable content gives way to content that changes more often, such as the last system text block or the final block of the newest turn.